Mitratech Legal, the Claude marketplace plugin for working with Mitratech TeamConnect, has two requirements. The first is TeamConnect with the ARIES™ module. The second is an MCP server set up by the user's ARIES administrator. The plugin's listing points to docs.aries.ai/claude for the setup steps.